**Q: How long is the risk part of a report made with the initiating-coverage skill, and does Claude write it from scratch?**

It runs 600-900 words, and it is not drafted fresh. In Task 5 (Report Assembly) of the initiating-coverage skill, part of the equity-research vertical plugin in Anthropic's `anthropics/financial-services` GitHub repository, Claude is told to pull the Risk Assessment from the company research document produced earlier in Task 1. The workflow asks for 8-12 risks in total, organized into 4 categories, with each risk described in 50-100 words. Risk Assessment is one of the synthesis sections in Step 4 of Task 5, written after the Investment Thesis and before the Price Target & Recommendation.